Last quarter a comic-book cataloguing startup tried Claude on Google's cloud, and this quarter it moved to Amazon's. A developer sets the AWS region and workspace ID correctly, but leftover variables mean her terminal commands never reach AWS.

In the `ant` CLI (1.42.0 or later for AWS), several credentials outrank the Claude Platform on AWS settings, and the first match wins. She must leave out `--profile`, set no Workload Identity Federation variables, and clear these:

```sh
unset ANTHROPIC_API_KEY ANTHROPIC_AUTH_TOKEN ANTHROPIC_PROFILE
unset ANTHROPIC_GOOGLE_CLOUD_PROJECT ANTHROPIC_GOOGLE_CLOUD_WORKSPACE_ID
unset ANTHROPIC_GOOGLE_CLOUD_LOCATION
ant auth status
```

The three Google Cloud variables are easy to overlook, and each of them outranks the AWS settings, as does every other item listed. The last command shows which credential source won, so she can confirm that AWS is the active one.